A skeptical teammate on a genealogy site's record-transcription project argues that SPIRE tokens are "their own format" and would need converting before any outside party, Anthropic included, could verify them.

Conversion isn't needed. A JWT-SVID, the token in which SPIRE issues a workload's SPIFFE identity, is an ordinary signed JSON Web Token. What an outside verifier needs is a standard place to find the keys, and the SPIRE OIDC Discovery Provider supplies it. This standalone helper publishes two things for the trust domain:

- a discovery document at `/.well-known/openid-configuration`
- a JWKS (JSON Web Key Set) endpoint for the trust domain's JWT signing keys

Once the provider is running, a JWT-SVID validates like any other OIDC token. For Workload Identity Federation with the Claude API, the team registers the provider's discovery URL as a federation issuer and keeps it publicly reachable over HTTPS.